A consultant is building a Zoom add-on for a sales team. It reads each rep's preferences, adjusts a few, and shows the available layouts for meeting recaps. He searches the permission list for something named after recap layouts and finds nothing.

No dedicated scope exists for that call in the granular OAuth scopes reference of the partner-built Zoom plugin (anthropics/knowledge-work-plugins). The endpoint "Get meeting summary templates" reuses the scope, or OAuth permission string, that reads user settings:

```
Get user settings               user:read:settings     user:read:settings:admin     user:read:settings:master
Update user settings            user:update:settings   user:update:settings:admin   user:update:settings:master
Get meeting summary templates   user:read:settings     user:read:settings:admin
```

Reading and changing settings each come in unsuffixed, `:admin` and `:master` variants. The templates endpoint lists only the unsuffixed and `:admin` forms, so `user:read:settings` or `user:read:settings:admin` is listed for both of his read calls.